A mapping company's agent, which has Claude label parcels in desktop GIS software, stops abruptly with an API rejection over an image. The developer forwards raw captures and expected the SDK to shrink them when needed.

The computer toolset, in beta in the Anthropic Python and TypeScript SDKs, never reads or resizes an image. The Claude API rejects any image above the model's limits, and that rejection ends the run. Sizing is the job of the driver, the `BetaAbstractComputerToolset20260801` subclass: it must scale every `screenshot` image and every `zoom` image before returning it. Long sessions add a second risk, since a single request can come to hold more than 20 images, and the API then applies a stricter limit to each one. After shrinking screenshots, the driver must also convert Claude's points to display pixels.